A data engineer keeps his team's procedures in a separate checkout called `team-tools`, next to the pipeline repository. Today he needs one of those procedures while working on the pipeline, and his usual workaround is to copy the folder over and delete it afterward.

The `--add-dir` flag of Claude Code avoids the copy. Skills are folders with a `SKILL.md` instruction file, and a skill at `.claude/skills/<skill-name>/SKILL.md` inside a directory passed with `--add-dir` loads for that session:

```bash
claude --add-dir ../team-tools
```

With this launch, `../team-tools/.claude/skills/backfill/SKILL.md` becomes available for the session. The load depends on the `project` setting source, which is on by default, and a `strictPluginOnlyCustomization` policy, bare mode, and `--safe-mode` each restrict it further. If the folder name clashes with an enterprise, personal, or project skill, the added skill gets a prefix and runs as `/<prefix>:<skill-name>`.